A parcel-locker company writes its backend in Go and its admin site in Ruby. Both need to create and update a record for each customer on Claude Models on Google Cloud (Anthropic managed). The Go developer finds only `client.Beta.UserProfiles` on the client, while the Ruby developer's call ends in `NotImplementedError`.

The symptoms differ but share a cause: outdated SDKs. The feature is user profiles, which this platform supports for create, retrieve, list and update (the docs don't list delete here). Go releases before 2.3.0 have only `client.Beta.UserProfiles`, and Ruby releases before 2.3.0 raise `NotImplementedError`.

Version 2.3.0 is therefore the minimum in both languages, and the latest SDK client is the recommended choice. The alternative to upgrading is to call the organization-level base URL.